Overnight, a farming cooperative's publishing job logged a server error while uploading a new crop-planning add-on for Claude. The morning engineer's instinct is to mark the release as "never happened" and press rerun.

That assumption is unsafe with the Plugins API for Claude Enterprise. A `5xx` from `POST /v1/organizations/plugins` does not show that creation failed: the plugin might have been created anyway. In addition, the SDK can send a failed upload again by itself, so a single call in the job's code can amount to more than one attempt.

Automation should therefore branch on the error. For any `5xx` other than `503` with `registration_pending`, the next step is to find out whether the upload was stored. The `registration_pending` case is different, since there the plugin is known to exist: the request is not resent, and the same files are uploaded as a version of `details.plugin_id`.